**Worked example: a derivative of Lora**

A type designer wants to add glyphs to Lora and publish the result. Lora appears in the THIRD_PARTY_NOTICES.md file of Anthropic's anthropics/skills repository as "Copyright 2011 The Lora Project Authors", with Reserved Font Name "Lora", under the SIL Open Font License (OFL) Version 1.1.

*What she starts from.* The files that the Copyright Holder(s) released under the OFL and clearly marked as such are the "Font Software", which may take in source files, build scripts and documentation. The collection of those components as the Copyright Holder(s) distributed it is the "Original Version".

*What she makes.* Adding to the components produces a "Modified Version". The definition covers any derivative made by adding to, deleting or substituting components of the Original Version, in part or in whole. Changing formats or porting the Font Software to a new environment also counts, so a format conversion with no new glyphs would be a Modified Version too.

*What she calls it.* A Reserved Font Name is a name specified as such after the copyright statement. Condition 3 bars a Modified Version from using one unless the corresponding Copyright Holder gives explicit written permission. Without that permission she needs a name other than Lora. The restriction reaches only the primary font name as presented to users.

*Whom she may mention.* Condition 4 forbids using the names of the Copyright Holder(s) or Author(s) to promote, endorse or advertise a Modified Version. An "Author" is any designer, engineer, programmer, technical writer or other person who contributed to the Font Software. Two exceptions exist: acknowledging their contributions, and acting with their explicit written permission. She may therefore credit the contributors, while an advertisement built on their names needs written consent.